**Briefing: The Sponsor's IND Safety Report**

An Investigational New Drug (IND) safety report is the notice through which a trial sponsor tells FDA and all participating investigators about potential serious risks. The FDA clinical protocol template in Anthropic's clinical-trial-protocol skill quotes the governing rule, 21 CFR 312.32(c)(1), in Section 8.3.6.

**Timing.** The risks may come from clinical trials or any other source. Notification is due as soon as possible, and "in no case later than 15 calendar days after the sponsor determines that the information qualifies for reporting".

**Threshold.** Any suspected adverse reaction that is both serious and unexpected must be reported. An adverse event is reported as a suspected adverse reaction only if evidence suggests a causal relationship between the drug and the event.

**Evidence of causality.** The regulation gives three examples:

- (A) One occurrence of an event that is uncommon and known to be strongly associated with drug exposure, such as angioedema, hepatic injury or Stevens-Johnson Syndrome.
- (B) One or more occurrences of an event that is not commonly associated with drug exposure but is otherwise uncommon in the population exposed to the drug, such as tendon rupture.
- (C) An aggregate analysis indicating that specific events observed in a trial occur more frequently in the drug treatment group than in a concurrent or historical control group. These may be known consequences of the underlying disease or condition, or other events that commonly occur in the study population independent of drug therapy.

**Content.** Each report must identify all IND safety reports previously submitted to FDA about a similar suspected adverse reaction. It must also analyze the significance of the reaction in light of those previous, similar reports or any other relevant information.